A team short on time can evaluate the tool in a single session on one real bug, and dropping it is a reasonable choice if that first session yields no value. Getting started does not involve learning a platform. One route is a terminal install of roughly two minutes, and the other is the "Code" tab in the Claude app, which the team may already use. Both routes lead to Claude Code, and this low-commitment trial is what the Claude Code champion kit proposes.